A stored sign-in that has stopped being valid can keep Claude Code from loading the organization settings a session needs, and no number of retries fixes it. The way out is the shell command `claude auth login`, which remains usable while sessions are blocked. Choosing **Sign in again** in the dialog closes Claude Code beforehand. The message that signals this case is `Your Claude session has expired`.